A library maintainer worries about what happens to native memory when someone using her wrapper from C# forgets to clean it up. She wants cleanup to run whether or not the caller remembers.

C++/CLI gives a `ref class` (a managed class) two cleanup members, and the Zoom plugin's UI Integration Guide for Zoom Video SDK Windows uses both together to guarantee native resource cleanup. The destructor, written `~ClassName()`, is called by C#'s `Dispose()` or by a `using` statement. The finalizer, written `!ClassName()`, is called by the garbage collector if Dispose wasn't called.

```cpp
public ref class ManagedWrapper {
public:
    ~ManagedWrapper();       // Destructor (IDisposable.Dispose)
    !ManagedWrapper();       // Finalizer (destructor fallback)
};
```

A careful caller triggers the destructor, and a forgetful one still gets the finalizer when the garbage collector runs it. In the guide, the deletion code sits in the finalizer and the destructor calls it.